**What a redacted advisor consultation still exposes**

A redacted consultation in Claude Managed Agents (beta header `managed-agents-2026-04-01`) is one where Anthropic's policy withholds the text that an advisor model returned to the agent's working model. The redaction hides content only. Four structural things remain visible to the developer: the advisor thread on which the consultation ran, the status transitions of that thread, its timing, and its usage. A developer can therefore still tell that the agent consulted its advisor and how many tokens the call consumed.